**MIT License and Anthropic's base action for Claude Code**

The MIT License is the license that covers Anthropic's thin GitHub Actions wrapper for installing and running Claude Code with the inputs a workflow provides. Anyone checking the details will find them in the project's LICENSE file. The project in question is the Claude Code Base Action, whose GitHub repository is `anthropics/claude-code-base-action`.